**Q: If I put two values in one Glean facet filter, a result has to match both of them, right?**

It's the other way around at that level. Per the enterprise-search skill's API reference in anthropics/claude-tag-plugins, the `values` within a single FacetFilter are OR'd, while separate entries in `requestOptions.facetFilters` are AND'd together. This filter matches results from either Slack or Jira:

```json
"facetFilters": [
  {"fieldName": "datasource", "values": [
    {"value": "slack", "relationType": "EQUALS"},
    {"value": "jira", "relationType": "EQUALS"}
  ]}
]
```

Adding a second entry to `facetFilters` would require results to satisfy that entry too. Each value has the form `{"value": "...", "relationType": "EQUALS"}`, and `relationType` is one of `EQUALS`, `ID_EQUALS`, `LT`, `GT` or `NOT_EQUALS`.